Halfway through the configuration file, Lucía stops. She expected a place to paste an access key so the service could call Claude models on Amazon Bedrock, and she would rather not manage one.

Claude apps gateway, the private endpoint that relays developers' Claude Code sessions, needs no key here. In `gateway.yaml`, a Bedrock entry in the `upstreams` block with an empty `auth: {}` makes the gateway authenticate via the AWS default credential chain:

```yaml
upstreams:
  - provider: bedrock
    region: <your-region>
    auth: {}
```

On ECS the credentials come from the task role. On EKS they come from the IRSA (IAM Roles for Service Accounts) role. The `region` value should match the `$AWS_REGION` used in the IAM policy so that the policy's ARNs cover it. This follows Anthropic's AWS example, which is not a supported production deployment. A Claude Platform on AWS upstream uses a different entry, credentials and IAM permissions.